On a sticky note above her monitor, Hannah has written five Claude Code instructions that a colleague showed her. She is a freelance front-end developer, and she suspects there are more. Today she wants to see how much the session has spent and cannot recall what to type.

Typing `/` opens Claude Code's command menu. A command is any input that starts with a slash, and `/` on an empty prompt shows every command available in her setup, including custom, plugin and MCP-provided ones (MCP, the Model Context Protocol, is an open standard for connecting external systems to Claude as tools). In the menu Hannah can find `/cost`, which shows token usage and spend for the session. A few commands vary by platform and plan, so her menu may not match her colleague's exactly.